Hana is building a personal-assistant app and has a spreadsheet of eighty things users might ask about times, dates and reminders. Her plan was to write one function per row, and she is dreading it.

An agent built with Claude makes most of those rows unnecessary. An agent is Claude given a goal and a set of tools, and its real power lies in combining simple tools in unexpected ways. Claude Academy's course on Claude with Google Cloud's Vertex AI illustrates this with only three: `get_current_datetime`, `add_duration_to_datetime` and `set_reminder`. Each is simple on its own, yet Claude calls one, two or all three to handle requests as different as "What's the time?", "What day of the week is it in 11 days?" and "Set a reminder to go to the gym next Wednesday". Hana can supply a few simple tools and let Claude do the combining.